Anthropic's "A guide to the anatomy of effective commerce agents" (September 2, 2026) splits the work on fees, disclosures, and other regulated content between model and server. The model chooses which product to disclose, and the server supplies every word from approved copy. The same fee fields sit on the merchant agent's protected list, a set of fields no change may touch, so neither the consumer side nor the merchant side can change or paraphrase them. Evals check the rendered strings byte for byte.